**Q: Is it fair to say that picking an older saved portfolio for the analytics shows me the past, and using current holdings shows me the present?**

That is how the `/pre-meeting` skill in Anthropic's Claude for Financial Advisors plugin frames it. A saved portfolio on the analytics platform is a point-in-time artifact that answers "how this looked then", while today's holdings answer "how it looks now". When Claude has to ask an advisor which to analyze, because several saved portfolios are plausible or one predates the review period, the skill has it give this trade-off in a line before listing the options.